# Design note: capping, pausing, and removing Claude Tag

An organization on a Team or Enterprise plan that runs Claude Tag (Claude in its Slack channels) has three separate controls for reining it in. They differ in location and in consequence.

**Where the controls sit.** After launch, Claude Tag is changed from `claude.ai/admin-settings/claude-tag`. Organization-wide settings such as **Enable Claude Tag in Slack**, **Direct messages**, and **Model** occupy the top of that page. Under them, **Claude's access** has five tabs: **Bundles**, **Claude's connectors**, **Personal connectors**, **Skills and plugins**, and **Channels**.

**Capping cost.** The spend limit caps how much of the organization's usage balance Claude Tag can use each month. It has its own address, and after launch it is changed at `claude.ai/admin-settings/usage/claude-tag`.

**Turning the product off.** The **Enable Claude Tag in Slack** switch at the top of the Claude Tag page turns Claude Tag off. Its effect extends beyond channels, because switching it off also turns off direct messages.

**Removing a workspace.** The **Slack** page, reached from the **Channels** tab, has a **Connected workspaces** area. An admin goes there to pair another Slack workspace or to disconnect one. Disconnecting permanently deletes that workspace's Claude data.

| Goal | Control | Consequence to know |
| :- | :- | :- |
| Cap monthly usage | Spend limit at `claude.ai/admin-settings/usage/claude-tag` | Limits use of the organization's balance |
| Turn Claude Tag off | **Enable Claude Tag in Slack** | Direct messages turn off too |
| Drop one workspace | **Connected workspaces** on the **Slack** page | The workspace's Claude data is permanently deleted |